**There's an odd little patch of cells at the edge of my Claude Science cell map. How do I point Claude at just those cells instead of describing where they are in words?**

Draw around them. The single-cell map in Claude Science, where each dot is one cell from your data, has a selection tool for this:

1. Click **Select**.
2. Draw around the cells that interest you.
3. Click **Ask Claude**.

Since you draw the boundary yourself, you decide which group of cells the question is about. This differs from selecting a cell type's name, which shows that type's cell count and marker genes. Do this on a computer, because phones and tablets show only a picture of the result or its text.